**Glossary: terms you meet when maintaining a Claude Enterprise MCP tunnel**

**Connect token.** This is one of three expiring credentials in the tunnel stack. It is handled the same way under every certificate option: its expiry date is on the tunnel's page, and you replace the token before that date.

**Server certificate and certificate authority (CA).** These are the other two expiring credentials. Requests through the tunnel fail once the connect token, the server certificate or the CA expires, so all three need separate reminders.

**Certificate option.** A tunnel uses one of three: setup token, your own CA, or your own server certificate. The option determines where the server certificate and CA dates are found and what to do before them. With a setup token or your own CA, the server certificate's date is in your install and the CA's date is on the tunnel's page. With your own server certificate, you set both dates.

**Tunnel's page.** An Owner opens it in claude.ai from **Organization settings > Tunnels** (https://claude.ai/admin-settings/tunnels). "Owner" covers both the Owner and Primary Owner roles.

**Revoke.** This action is in the three-dot menu of each connect token and each CA on the tunnel's page. A tunnel can hold more than one connect token and more than one CA, so a replacement is deployed first and an Owner revokes the old credential afterward.

**Research preview tunnel.** An existing tunnel falls in this group if its page shows a **Beta** badge, shows **Beta token**, or has no **Connect tokens** section. Read the guidance on upgrading from research preview first if your tunnel matches any of these signs.